The agents, sessions and environments endpoints of Claude Managed Agents (`/v1/agents`, `/v1/sessions` and `/v1/environments`) share the data handling status listed for memory stores, the beta feature for persistent agent memory. That status has two parts. The endpoints are not eligible for HIPAA. They are also not eligible for zero data retention (ZDR), except for self-hosted Managed Agents under Legacy ZDR.